# Pre-launch checklist: Claude Tag on a Claude Code self-hosted runner behind an authenticating proxy

This checklist suits a team routing Claude Tag sessions to a Claude Code self-hosted environment (public beta on Team and Enterprise plans) whose runners, the processes that execute sessions, leave the network through a proxy requiring authentication.

**Proxy authorization**

- [ ] On the runner host, execute the command given to `--proxy-authorization-command` yourself. Its stdout must contain the entire header value.
- [ ] Start the runner and confirm it stays up. An exit with `could not start the proxy-authorization listener` means its loopback listener couldn't be opened.

**Slack reply reminder prerequisites**

The control plane supplies a hook that serves as Claude Tag's reply reminder. When Claude Tag sometimes fails to post in Slack, these are the items to confirm.

```bash
claude --version    # needs v2.1.229 or later
python3 --version   # must succeed inside the runner image
```

- [ ] The version is v2.1.229 or newer, since supplied hooks are ignored by older runners.
- [ ] `python3` works in the image, because the hooks invoke it.

**Settings that can block the hook**

| Key | Where it takes effect |
|---|---|
| `disableAllHooks` | `managed-settings.json`, the runner user's `~/.claude/settings.json`, the repository's `.claude/settings.json` or `.claude/settings.local.json` |
| `allowManagedHooksOnly` | managed settings |
| `strictPluginOnlyCustomization`, when it covers hooks | managed settings |

- [ ] None of these keys turns hooks off in any listed location, including the repositories that sessions will use.